**My manager wants a verdict on Claude Fable 5 by Friday. Backlog has easy tickets, medium tickets, and one monster we shelved because earlier models couldn't handle it. Which goes first?**

Start with the monster. The recommended first task for Claude Fable 5 sits at the top of your difficulty range, harder than what you would assign to prior models.

Claude Fable 5 takes on problems that were too complex, long-running, or ambiguous for earlier models, and the teams seeing the best outcomes apply it to their hardest unsolved problems. It also performs reliably on straightforward tasks, but testing it only on simpler workloads tends to undersell its capability range. When you hand over the shelved project, have Claude Fable 5 scope it and ask clarifying questions before carrying it out.